Yuki maintains a support agent for a software product and is frustrated that what came up in last week's conversations never reaches this week's. She wants past work condensed automatically and made available to later runs without those runs altering it.

The Claude Managed Agents cookbook `CMA_dreaming_with_a_dynamic_workflow.ipynb` builds a small working "dream" for this purpose. The process has three parts. The agent's finished sessions are exported as transcripts. A dynamic workflow then distills those transcripts into a wiki-style memory store. Future sessions mount that memory store read-only, so they can consult it but not write to it through that mount. The notebook runs the whole process every night from cron, the scheduler for recurring jobs. Following it, Yuki gets a nightly job that turns completed sessions into memory for the sessions that come next.